Priya is a freelance developer starting her first app that runs inside Zoom, and she wants to know the smallest set of settings she must fill in. The Zoom Apps SDK environment variables reference in the partner-built Zoom plugin, part of Anthropic's knowledge-work-plugins GitHub repository, marks three `.env` keys as required. `ZOOM_APP_CLIENT_ID` serves OAuth and the app's identity. `ZOOM_APP_CLIENT_SECRET` is used for the OAuth token exchange. `ZOOM_APP_REDIRECT_URI` holds the OAuth callback URL. OAuth is the authorization flow in which the app's tokens are generated, and each of the three keys plays a part in it. Priya begins her `.env` file with these names and fills in the values from Zoom Marketplace:

```
ZOOM_APP_CLIENT_ID=
ZOOM_APP_CLIENT_SECRET=
ZOOM_APP_REDIRECT_URI=
```

The reference rates its other three keys lower: `ZOOM_APP_URL` is usually needed, `SESSION_SECRET` is recommended, and `ZOOM_APP_BASE_URL` is optional.